# Prospect-facing and internal outputs of prospect-intake, compared

The prospect-intake skill in Anthropic's Claude for Financial Advisors plugin produces three documents and handles them according to who will read them. The Prospect Summary (A) and the What-to-Expect Memo (C) are for the prospect. The Analyst Handoff (B) is for the firm's analyst team.

| | A and C | B |
|---|---|---|
| Audience | The prospect | Internal |
| /compliance review in Step 4 | Yes | No |
| Conversion to .docx or .pdf | Offered to the advisor | Markdown is fine |

**Review.** A and C go through /compliance because prospect-facing documents fall under the same marketing/antifraud rules as client communications. B skips that review since it stays inside the firm.

**Files.** Each reviewed document gains two files, an analysis and a redraft, named from the document's own file:

- A: `prospect-summary-compliance-analysis.md` and `prospect-summary-compliance-redraft.md`
- C: `what-to-expect-compliance-analysis.md` and `what-to-expect-compliance-redraft.md`

All four must exist before the intake counts as done. A review that finds nothing to change still writes a redraft, so a clean result doesn't excuse a missing file.

**Format.** At the end, the skill has Claude ask whether the advisor wants A and C converted to .docx or .pdf. Neither format is created unless the advisor asks for it.

**CRM notes.** B's detail is also kept out of one fallback in the CRM (customer relationship management system) step. Where the CRM's tools can't attach a file, the summary Claude shows the advisor proposes a note on the contact or opportunity instead. That note names the three files and says where they are saved, and it contains none of B's line items. Where the tools can't create a contact, the summary states this and the files are handed back.